An operations manager at a publishing house has a short checklist before he enables anything new in Claude for his editors. He needs to know what can be switched on now, which controls come with it, and where the instructions are.

The agenda that Anthropic announced for its Oct 22, 2026 webinar, "Claude Rearview Roadmap Review: October 2026," lined up with that checklist. Attendees were to learn which recent launches were ready to turn on, along with the admin settings that came with them. The session was also to cover what had changed in three areas: Claude apps, enterprise controls and the Claude Platform. Finally, it was to point attendees to setup guides for everything covered. The manager could attend with his checklist, note the ready launches and their admin settings, and then follow the setup guides for the ones he chose to enable.